**Decision guide: how far to take interview debriefs in Claude Cowork**

Claude Cowork can write a debrief brief, a synthesis of interviewer scorecards for a hiring panel. The right amount of setup depends on how often you need one and who else does.

**You have one debrief coming up.** A working folder and a prompt are enough. The Human Resources plugin is not required, so if an admin manages plugins and hasn't made it available yet, go ahead without it.

**You run debriefs every week.** Create a Cowork project from the role folder. The competency rubric and your instructions stay attached to it.

**You have your own standards for the brief.** Put them into a skill. A plugin skill such as `/recruiting-pipeline` is a starting point that you can edit in a few minutes of conversation, and you can alternatively save the work you have done as a skill of your own. One prompt covers both routes:

```
Make what we've done in this task so far into a skill, or edit the /recruiting-pipeline skill with my feedback.
```

From then on the skill runs with your practices.

**You want the brief ready before the meeting begins.** Schedule it. Type `/schedule` in the prompt or open Scheduled in the Cowork sidebar:

```
/schedule Weekdays at 9am. Check the hiring folder for candidates with all scorecards in, run /recruiting-pipeline on each, and write the brief to Hiring/<role>/debrief.
```

**Several hiring managers and recruiters run debriefs.** Share the customized skill. It carries your rubric, your convergence threshold and the rule that humans make the decision, so everyone arrives with the same brief and the panel discusses open questions instead of re-reading scorecards.